**A network failure is a network failure, so `APIConnectionError` handles them all in Claude's Python SDK, yes?**

Only the ones that happen before a response arrives. In that window, `anthropic.APIConnectionError` catches every connection failure, including a client timeout, where the SDK stopped waiting. To single out the timeout, catch the narrower `anthropic.APITimeoutError` first.

After a stream has started, the exception changes. A connection that drops or stalls in mid-stream raises `httpx2.TransportError`, which comes from `httpx2`, the SDK's HTTP library. Even the broad `anthropic.APIError` misses it, so streaming code needs a separate clause. In this sketch, `stream_from_claude` is your own function:

```python
try:
    stream_from_claude()
except anthropic.APITimeoutError:
    ...  # client timeout
except anthropic.APIConnectionError:
    ...  # failed before a response
except httpx2.TransportError:
    ...  # dropped or stalled mid-stream
```